A graduate student named Tobias asked Claude Code to fix one function in a long analysis script. Reviewing the change afterward, he wanted to know where in the file it landed, but the view gave him no line numbers and none of the surrounding script.

He was using Replay Theater, a Claude Code mod from the claude-code-playground repository that steps through the last turn's file edits one diff at a time. For an Edit tool call, the mod compares two values from the call: `old_string`, the text being replaced, and `new_string`, its replacement. It does not diff the whole file, and the file's line numbers aren't shown.

The pane does name the file and the tool, and it counts added and removed lines. To find the exact spot, Tobias can open that file and search for the replacement text.